**Is there anything in the Claude marketplace for doing taxes?**

Yes. Intuit TurboTax is listed as a plugin in the Claude marketplace, and its one-line description reads "Estimate tax refunds and connect with live tax experts." That tagline names two jobs: working out an estimate of a refund, and putting the user in touch with live experts who handle taxes. The listing page carries an "Add to Claude" button for connecting the plugin. It describes the estimates as federal, and it also says that the plugin's Intuit TurboTax-powered tools help users discover their filing options.